# How to upload a marketplace .zip for validation with curl

These steps call Validate Plugin Marketplace Archive in the Plugins API. It checks whether a plugin marketplace (a directory described by `marketplace.json`) would synchronize into claude.ai, and it does so without connecting or storing anything.

**1. Confirm eligibility.** Your organization must be a Claude Enterprise organization. The Plugins API is unavailable to Claude Platform (Claude Console) organizations and to any organization with HIPAA readiness enabled.

**2. Pick a key.** Use an Admin API key that holds `read:plugins` or `write:plugins`. The scopes `read:org_audit` and `read:compliance_org_data` do not open this endpoint.

**3. Build the archive.** Zip the marketplace directory with DEFLATE or STORE compression and keep it at 32 MB or less. The contents may sit at the root of the archive or inside a single wrapping folder, which is the layout a Git host's download produces.

**4. Send it as form data.**

```bash
curl https://api.anthropic.com/v1/organizations/plugin_marketplaces/validate_archive \
    -H 'Content-Type: multipart/form-data' \
    -H 'anthropic-version: 2026-10-21' \
    -H "Authorization: Bearer $ANTHROPIC_API_KEY" \
    -F 'archive=@marketplace.zip'
```

The body holds exactly one file part, named `archive`, with a filename attached. Omitting the filename, adding a second archive part or including any other form field produces a 400. An archive over 32 MB produces a 413.

This request carries no beta header, so `anthropic-version` is mandatory. The endpoint also accepts `anthropic-beta: ce-plugins-2026-09-01`, but does not require it.

**5. Read the result.** The JSON response is a `plugin_marketplace_validation_report`, and its `valid` field gives the overall verdict.